**What `2025-11-25` added to MCP elicitation**

The `2025-11-25` version of the Model Context Protocol (MCP) specification introduced a way for servers to direct users to external URLs for out-of-band interactions, meaning ones that happen outside the MCP client. That addition was URL mode elicitation. Developers who build on it under version 2026-07-28 should know that it is not declared final, since how it is designed and implemented may change in later revisions of the protocol.